When a caller to a bicycle repair shop's chat assistant moves from troubleshooting to booking a service slot, the developer pastes new rules into the user's text, because the Amazon Bedrock Converse API offers no better route. The feature that fits is the mid-conversation system message, a system instruction placed partway through a conversation, and Converse takes none.

It is generally available on the Claude API, Claude Platform on AWS, Amazon Bedrock, Google Cloud Vertex AI and Microsoft Foundry. Supported models are Claude Opus 5, Opus 5.6, Opus 5.5, Opus 4.8, Fable 5, Fable 5.1, Fable 5.2, Mythos 5, Mythos 5.1, Mythos 5.2, Sonnet 5.6, Sonnet 5.5 and Haiku 5.5. Claude Sonnet 5 is excluded.

Switching to Bedrock's InvokeModel API can work, but its list is shorter: ARN-versioned models and older Mythos models don't accept these messages there.